A marketing lead reviewing her team's saved AI requests finds elaborate personas, tags around every line, and vague asks buried underneath. She wants a checklist of what to cut and what to fix. Anthropic's "Best practices for prompt engineering for 2026" names six common mistakes:

- Over-engineering, since longer, more complex prompts are not always better.
- Ignoring the basics, since advanced techniques won't help an unclear or vague core prompt.
- Assuming the AI reads minds, since ambiguity leaves room to misinterpret.
- Using every technique at once instead of selecting those that address the specific challenge.
- Forgetting to iterate, since the first prompt rarely works perfectly.
- Relying on outdated techniques.

On the last point, the guide says XML tags (markers such as `<athlete_information>` around content) and heavy role prompting (assigning an expert persona) are less necessary with modern models. It says to start with explicit, clear instructions.